Before a summer practice, a youth soccer coach looks at dark clouds to the west and a hot field underfoot. She wants to follow what the weather is doing now and what is coming next, and she would like to do it from Claude.

AccuWeather®, a plugin listed in the Claude marketplace, names four features for this purpose: MinuteCast®, RealFeel®, RealFeel Shade™ Temperature and live radar. The listing says these are for monitoring current and upcoming conditions "wherever you are", and it presents the four as included features, not as the complete set. With the plugin added to Claude, the coach can use live radar and MinuteCast® as the clouds approach, and consult RealFeel® and RealFeel Shade™ Temperature when deciding how to run the session.